"Hosting Your Agent" is recipe 07 of the Claude Agent SDK cookbook in anthropics/claude-cookbooks (notebook `07_Hosting_the_agent.ipynb`, companion code `hosting/`). It deploys the research agent from recipe 00 through three tiers of operational maturity. Docker provides local and single-VM hosting for the dev loop and internal tools. Modal provides managed serverless hosting with a URL and scale-to-zero. Kubernetes provides multi-tenant deployment in your own cluster. The agent code, container image and HTTP interface are identical at every tier.